**Q: If a transcript from my Claude eval contains a remote image link and my escaping slips, can the review page still be kept from requesting it?**

Yes, that is the job of the `Content-Security-Policy` meta tag that every custom eval or hillclimb HTML page carries. Use this policy exactly:

```html
<meta http-equiv="Content-Security-Policy"
      content="default-src 'none'; script-src 'unsafe-inline'; style-src 'unsafe-inline'; img-src data:">
```

With it in place, nothing embedded in the page can load anything from the network. Inline scripts and inline styles are permitted, so the page's own code still works. Images are limited to `data:`, which means that any image you want displayed has to be inlined as a `data:` URI. The policy accompanies escaping and does not replace it: every value read from disk still gets escaped.